**Q: So in the Clinical Trial Protocol skill, Class III devices get PMA research and Class II get 510(k), yes? And what if my Class II device has no predicate?**

Yes on both assignments. Step 2A.2 of the Clinical Trial Protocol skill in anthropics/healthcare, the pathway decision, sends a Class III (high-risk) device to the PMA Research Track, Step 2A.3a. A Class II (moderate-risk) device goes to the 510(k) Research Track, Step 2A.3b, which searches the FDA's 510(k) Database for predicate devices. If no predicates are found, the skill tells Claude to consider the De Novo Track, Step 2A.3c, which is the track for novel devices. The instruction is to consider De Novo, not to switch to it automatically.